An internal tools developer at a hotel group is asked whether a single credential could read data from several of the company's Claude organizations.

It can, under one condition. Claude's centralized management, which Anthropic released in beta on November 5, 2026, gives the parent organization an admin console at admin.claude.com. The parent organization represents the company across its Claude Enterprise and Claude Platform organizations. Admins there can create Compliance API keys that can read data across organizations, provided the parent organization includes at least one Claude Enterprise organization.

So the developer first confirms that the hotel group has a Claude Enterprise organization under its parent. If the group had only Claude Platform organizations, the condition would not be met. She also checks the setup guide, since not every parent organization or organization was eligible at the beta launch.